# If-then rules for stepping away from Claude Opus 5.6

Claude Opus 5.6 (`claude-opus-5-6`) is the model to try first for most workloads, especially agentic coding and knowledge work that runs a long time, such as multihour autonomous coding agents. These rules cover what changes when you pick Claude Fable 5.2, Claude Sonnet 5.6 or Claude Haiku 5.5 instead. Prices are input / output per million tokens.

**If the reason is more room, stay.** All four models have a 1M-token context window and a 128K max output.

**If the reason is cost, move down the list.** Fable 5.2 is $8 / $40, Opus 5.6 is $4 / $20, Sonnet 5.6 is $2 / $10, and Haiku 5.5 starts from $0.10 / $0.50.

**If the reason is response time, look at Sonnet 5.6 or Haiku 5.5.** They are rated fast and fastest, against moderate for Opus 5.6 and Fable 5.2. These labels only compare the current models with each other. Prompt length, output length and thinking effort determine the latency you actually see.

**If recent knowledge matters, prefer Opus 5.6 or Sonnet 5.6.** The reliable knowledge cutoff is the date through which a model's knowledge is most extensive and reliable. It is October 2026 for those two and June 2026 for Fable 5.2 and Haiku 5.5.

**If you move to Fable 5.2 without setting effort, expect a different default.** Effort steers how much the model thinks. On the Claude API it defaults to `high` on Fable 5.2 and to `medium` on the other three. A model listed without a default value doesn't accept the parameter.